# Comparing the three vault credential categories in Claude Managed Agents

A vault in Claude Managed Agents lets a developer register third-party credentials once and reference them through `vault_ids` when creating a session, with Anthropic handling OAuth refresh. A vault has an ID prefixed `vlt_…` and is created with a `display_name` and optional `metadata`. Vaults are workspace-scoped: anyone holding a workspace key can reference them, and access is revoked by deleting or archiving. In every category the secret values are write-only and are never returned.

| Category | Keyed by | What it holds |
|---|---|---|
| `mcp_oauth` | `mcp_server_url` | `access_token`, `expires_at` and an optional `refresh` block |
| `static_bearer` | `mcp_server_url` | a fixed `token` |
| `environment_variable` | `secret_name` | a secret stored as an opaque placeholder |

The first two authenticate to MCP servers. With `mcp_oauth`, Anthropic refreshes automatically using the `refresh` block, whose `token_endpoint_auth.type` is `none`, `client_secret_basic` or `client_secret_post`.

The `environment_variable` category works differently. The real value is substituted only at egress, so the agent never sees it. An optional `injection_location` of the form `{header, body}` limits where in the outbound request substitution happens. The API default is both places, while credentials created in the Console use the header only. The credential carries its own `networking.allowed_hosts`, which controls the hosts the secret is used for. That list is separate from the environment's networking settings, and both must allow a host.

According to the feature inventory in Anthropic's launch-your-agent repository, refreshed on 2026-09-21, `environment_variable` credentials were not yet supported on self-hosted environments, and they break SigV4 and other signature-based clients.